**If it ain't broke, why fix it? Our legacy workspace key for the Claude API has never failed once, and migrating takes time.**

Its durability is the weakness. A workspace key acts as no one, so it keeps working after the people who set it up have left; their departure doesn't stop it. Replacing it gives you better security and better observability. Personal keys and service account keys are tied to an identity and don't outlive their owners: a personal key stops when you leave the organization or are removed from it, and a service account key stops when the service account is archived. Depending on where your code runs, Workload Identity Federation or CLI sign-in may be the right replacement instead of a new key.